Amazon Bedrock and Amazon Bedrock (bedrock-runtime) share no models in their fallback credit support lists. Fallback credit is the Messages API beta that reduces the cost of retrying a refused Claude request on another model.

| Offering | Models in beta |
| --- | --- |
| Amazon Bedrock | Claude Opus 5.5, Claude Opus 5, Claude Sonnet 5.5, Claude Fable 5.1, Claude Fable 5, Claude Mythos 5.1 |
| Amazon Bedrock (bedrock-runtime) | Claude Opus 5.6, Claude Sonnet 5.6, Claude Fable 5.2 |